**Q: Just checking before I demo this to my manager: nCino Mortgage Admin MCP has tools for organizations and the company itself, not only for people. True?**

True. Beyond its tools for loan officers, team members and partners, nCino Mortgage Admin MCP lists these four in the Claude marketplace:

```
ncino_mortgage_create_organization
ncino_mortgage_get_organization
ncino_mortgage_get_my_company
ncino_mortgage_get_job
```

The first two pair `organization` with the verbs create and get. The remaining two both use get, one with `my_company` and the other with `job`. The plugin's listing describes it as a way for administrators to manage org structure as well as nCino Mortgage users directly from Claude.